**What a Priority Tier commitment contains**

The Claude API's service tiers, now a legacy feature, decide how a request is prioritized. Standard is the default tier for API requests and offers best-effort availability. Priority Tier places requests ahead of all others, and only an organization that already holds a capacity commitment can use it.

Such a commitment has four parts. The first is a number of input tokens per minute, and the second is a separate number of output tokens per minute. The third is a duration, which is one of four lengths: 1, 3, 6, or 12 months. The fourth is a specific model version. A commitment therefore names one version, such as Claude Opus 4.8, and the two token rates are the capacity committed for that version.

Within that capacity, Priority Tier supplies prioritized computational resources and targets 99.5 percent uptime. The figure is stated as a target. The prioritization helps keep "server overloaded" errors to a minimum, even at peak times.

The per-minute numbers mark where priority treatment ends. When traffic goes past the committed capacity, the extra requests drop to the standard tier automatically. An organization that holds enough Priority Tier input and output capacity for a request has it assigned to Priority Tier, and otherwise the request proceeds as a standard one.

Commitments can no longer be purchased. An organization with an existing one can keep using Priority Tier through its contract end date.